**Q: A few plugins in our public marketplace repo point to sources elsewhere. One is in a private GitHub repo and another is on a non-GitHub host. What will validation do with them?**

The Validate Plugin Marketplace Repository endpoint (`POST /v1/organizations/plugin_marketplaces/validate_repository`, in the Plugins API for Claude Enterprise organizations without HIPAA readiness enabled) treats those two differently. Plugin sources that live outside the marketplace are fetched from GitHub anonymously. Your private one will therefore show up in the report as not found, or as needing a GitHub sign-in.

The source on the other host isn't fetched during validation at all. The report instead notes that it will be checked when the marketplace actually synchronizes into claude.ai, so validation leaves that source unverified.